**Q: What comes back after I update a user profile's Google data controls in the Claude API?**

The beta endpoint Update Google-Managed Data Controls (`POST /v1/user_profiles/{user_profile_id}/providers/google/data_controls`) returns a `BetaGoogleManagedDataControls` object, which holds the profile's encryption key and storage bucket settings for Claude on Google Cloud's Agent Platform. In the example 200 response, `type` is `"google_managed_data_controls"`, and the other top-level fields are `user_profile_id`, `updated_at`, `bucket_label_value`, `cmek` and `storage`. The last two are the customer-managed encryption key control and the customer-owned storage control. Sample values include `"uprof_011CZkZCu8hGbp5mYRQgUmz9"` for `user_profile_id` and `"2026-08-30T09:14:03Z"` for `updated_at`.